**Comparison: Claude Marketplace Purchases and Linked Billing**

Anthropic offers two ways to pay in connection with the Claude-powered partner products on Claude Marketplace. Either one can use an Anthropic commitment, but they pay for different things and are separate from each other.

| | Marketplace purchase | Linked billing |
|---|---|---|
| What is paid for | The partner's product | The Claude usage inside the partner's product |
| Release status | Limited preview | Beta |
| Role of a commitment | An eligible organization with a commitment applies a portion of it | An existing commitment can be used, or the customer can pay as you go |
| Products covered | Eligible agents and products from participating partners | Only products that support it |

With a Marketplace purchase, the commitment goes toward the product itself. The spend comes from budget that was already approved, so no new budget request is required. Eligibility is checked by selecting "Request to buy" or by talking to the Anthropic account team.

Linked billing works differently. The customer pays for Claude usage in the partner's product from its own Claude Platform organization, and it does so without sharing an API key. Anthropic bills that organization directly, under the billing terms it already has. Some promotional credits cannot be applied to this usage. If the partner's product charges a subscription, that subscription is billed separately from the Claude usage that Anthropic invoices.